"Which of our connectors sign in properly, and which just send fixed headers?" A platform engineer at a publishing house gets this question from a colleague who is tidying up the organization's Claude integrations. Opening each connector one at a time would take the afternoon.

In Claude's Compliance API, `GET /v1/compliance/activities` returns an `mcp_server_created` activity for each MCP server added to the organization. Its optional `auth_method_type` field shows how the connector authenticates: `no_auth`, `oauth`, `static_headers` or `unspecified`. The engineer filters with `activity_types[]=mcp_server_created` and groups the results by that field.

One trap matters for his report. The field appears only when the request that added the server declared an authentication method, and it is absent otherwise. A missing `auth_method_type` therefore belongs in an "undeclared" group, separate from `no_auth`.